**Why an MCP Events entry may mean draft support**

An entry showing that a client handles event subscriptions by poll, push or webhook often reflects the draft version of the specification. That holds for most of the implementations recorded for the Model Context Protocol (MCP) Events extension in the MCP Extension Support Matrix. The reason is timing: they predate the point at which SEP-3415 became Final. An Events entry in the matrix therefore does not, by itself, show that a client follows the Final text.